**We moved from Team to Enterprise last quarter. Will that show up as a second `subscription_started` in the Compliance API?**

Look for a different type. A plan upgrade, such as Team to Enterprise, has its own activity in the feed at `GET /v1/compliance/activities`: `subscription_upgraded`. The `subscription_started` type is defined as the creation of a new subscription.

On a `subscription_upgraded` record, `old_plan` holds the previous plan type and `new_plan` holds the plan type after the upgrade. Both fields are optional and can be `null`. To narrow the feed to upgrades only, filter on the type:

```
GET /v1/compliance/activities?activity_types[]=subscription_upgraded
```